**Lag or cut-off text in the Claude Code status bar**

Lag in the bar at the bottom of Claude Code can come from slow commands such as `git status`, since the status line script is executed often while a session is active. Caching the results of those operations is the remedy. Text that is cut off or wraps awkwardly has a different cause: the bar is only so wide, and the script printed more than fits. Trimming what the status line script outputs addresses that problem.